A downloaded PNG that is a few kilobytes larger than the size `ls -l` reported in the sandbox is expected when you use the Claude API's code execution tool with the Files API. Its checksum won't match the in-container version either, although the picture itself is unchanged. Nothing in your request turned this on, and your response-handling code needs no adjustment for it. The extra bytes are the C2PA Content Credential manifest, which is embedded in supported image, video, and audio files that Claude produces.